**HIPAA readiness: 30-day storage of captured local content**

HIPAA readiness changes how long Anthropic holds content from local sessions, the Claude Enterprise sessions on users' machines that the Compliance API returns. With it enabled, captured content is stored for 30 days from capture, and the usual 6-year default does not apply. The organization's custom conversation retention period takes effect only if it is shorter than 30 days, in which case the shorter period is the one used.